**Can I mark any tool result as still running?**

No. In the Claude Messages API, a `tool_result` block can set `status: "running"`, or follow an earlier result of the same call, only when the call's tool is a custom tool that the request defines. Otherwise the API rejects the request with a 400 error such as this one:

```text
messages.2.content.0: a `tool_result` can set `status: "running"`, or follow an earlier result of the same call, only when the call's tool is a custom tool that the request defines.
```

The restriction covers both async tool patterns: the result that reports a call as running, and the later result for that same call. Use the path at the start of the message to find the result, then check that its call belongs to a custom tool defined in the request.